Statistical power analysis for a clinical trial protocol is done by a Python script named `sample_size_calculator.py`, and that calculator ships with its own unit tests in `test_sample_size_calculator.py`. Both files are utility scripts, kept together in a folder called `scripts/`. They belong to the clinical-trial-protocol-skill, which Anthropic publishes in the Life Sciences Marketplace for Claude Code to generate trial protocols for drugs or medical devices.